HTTP 401, or a report of missing or expired credentials, has a method-specific check in Claude Desktop on 3P with Claude Models on Google Cloud (Anthropic managed), the Claude API that Anthropic operates and bills through Google Cloud. For authentication methods other than in-app Google sign-in, verify the one in use. With gcloud sign-in, the user needs a current sign-in. With a helper script, which is the organization's own tooling for getting Google access tokens, the script must print a current token. With a credentials file, the credential that the file holds or points to must still be valid.